**Everyone in our org is suddenly blocked from Claude, yet our AI security server logs show no denials and no user traffic. How can it block what it never sees?**

This pattern fits a tripped Inference hooks circuit breaker. Sustained failures attributable to your server trip it, and Anthropic then stops sending the server checks of any kind: prompts, tool calls, and files (file checks are in beta). Without verdicts, your **Failure handling** setting decides the outcome of each inspected request. If **Block the request** is selected there, members of your Claude Enterprise organization stay blocked until the breaker resets.

Confirm it on the Inference hooks settings page, where **Endpoint status** reads Tripped. Then repair the server and turn **Enforce verdicts** back on.